Tool descriptions and schemas are, according to the Claude Cookbook customer service agent recipe (published April 3, 2024; Python `anthropic` SDK; model set to `claude-opus-5-5`), what enable Claude to understand and use its tools effectively when assisting customers. The `description` states what a tool does and returns, and the `input_schema` lists its parameters and marks the required ones:

```python
{
    "name": "get_order_details",
    "description": "Retrieves the details of a specific order based on the order ID. Returns the order ID, product name, quantity, price, and order status.",
    "input_schema": {
        "type": "object",
        "properties": {
            "order_id": {
                "type": "string",
                "description": "The unique identifier for the order.",
            }
        },
        "required": ["order_id"],
    },
}
```